**"Stable" on seven platforms, yet API tracing on only three? What am I misreading about Claude's OpenTelemetry support?**

Nothing, because those are two different lists. The OpenTelemetry feature as a whole is stable on seven platforms. API tracing, the part where the Claude API emits spans, is supported on the Claude API, Claude Platform on AWS, and Claude Models on Google Cloud (Anthropic managed).

That leaves four platforms where the feature is stable but API tracing is not supported:

- Amazon Bedrock
- Amazon Bedrock (bedrock-runtime)
- Microsoft Foundry
- Claude Models on Google Cloud (Google managed)

SDK tracing, which runs through the Anthropic SDK, has its own platform availability. If you deploy on one of those four, check the availability of SDK tracing for your platform.